**Q: Where do I switch on multiagent features in Claude Managed Agents? And do I have to commit to one style of coordination per agent?**

The configuration lives in the `multiagent` block of the agent's definition, and that block has a `type`:

```json
{
  "multiagent": { "type": "multiagent_20261001" }
}
```

You don't have to pick just one style. With `multiagent_20261001`, one agent can use all three approaches together: subagents that it delegates to, dynamic workflows (programs it writes to run many agents in the background), and an advisor model that it consults for guidance. Each can be turned on or off.

The feature is in beta. On Amazon Bedrock this type is unavailable, and the block takes only `coordinator`.